Several SDK contributors keep colliding on the same Model Context Protocol (MCP) problem and coordinate through a scattered group chat. They want an official body that can deliver spec proposals and code.

A Working Group (WG) fits. SEP-2149, the MCP Group Governance and Charter Template (Final, created 2025-01-15; later changes are not reflected), first requires a widely acknowledged concern that needs coordination. Two pull requests follow, both gated by CODEOWNERS. The creation PR goes into `docs/community/<name>/overview.mdx` and needs approval by Maintainers. The charter PR goes into `docs/community/<name>/charter.mdx` and needs approval from a single Core Maintainer, who should notify all Core Maintainers. The WG Lead then approves the initial member list. The contributors should start by confirming that the wider community recognizes the concern, since formation depends on it.